**Pre-merge checklist for a pull request that cuts Claude API spend**

A reviewer can apply these checks to any change whose description promises savings.

1. **Does every rate trace to the Pricing page?** Anthropic's Pricing page holds the per-model rates and the multipliers, such as those for cache writes and cache reads. It has to be fetched before a dollar amount or multiplier goes into the description or the code. A price that the author remembers does not count as a source, whichever model it concerns.

2. **Do the expected savings come from the Cost Optimization page?** That page publishes the current measured expectations for each cost lever (a technique such as caching or batching) and recommends which model to start with. The author should cite the fetched page beside each figure taken from it and note when it was fetched.

3. **If that page could not be fetched, are the numbers gone?** The description should say that the fetch failed and size the savings in relative buckets, for example larger and smaller, without figures. A number from memory may appear only when nothing better is available and the requester still wants one. It then carries the label "unverified - from memory" at every occurrence, not just the first.

4. **Does the diff edit conversation history, `system` or `tools`, or switch models?** If so, the author needs to have read the Preserved thinking page before proposing it. That page lists which models run the preserved thinking check and what a failed check does on each of them, and it governs which history edits are valid.